"Risk detection limit reached" means that risk detection on a self-hosted Claude Managed Agents server hit its daily spend limit. The page can also show **Couldn't check any sessions**. The limit resets at 12:00 AM UTC. Wait until then, and either click **Run check** or let the daily check run. To stay under the limit, an administrator can select fewer agents.